**Starting Zoom Real-Time Media Streams from code**

To start a meeting's Real-Time Media Streams (RTMS) programmatically rather than from the Zoom client, a bot can make one REST call. The partner-built Zoom plugin for Claude shows in its RTMS bot example that a request returns an identifier and a status like this:

```json
{
  "rtms_id": "abc123def456",
  "status": "starting"
}
```

The request sends the body `{"type": "meeting"}` with the headers `Authorization: Bearer YOUR_ACCESS_TOKEN` and `Content-Type: application/json`. The example marks this step as optional, and the endpoint is `POST https://api.zoom.us/v2/meetings/{meetingId}/rtms`.